**Q: After upgrading the C# SDK, my `catch (InvalidOperationException)` around `StructuredOutput.Parse<T>` no longer catches bad UTF-8. What changed?**

The exception type did. Version 13.19.0 of the Anthropic C# SDK (2026-12-09) stopped `StructuredOutput.Parse<T>(JsonElement)` and `StructuredOutputModel.FromJsonElement<T>` from copying the element to a string, and invalid UTF-8 in the element began raising `JsonException` in place of `InvalidOperationException`. Catch `JsonException` around the parse.

Two cases don't throw during parsing at all: when `T` has no property for the bad value, and when the property holds it as raw JSON, meaning a `JsonElement`, an `object` or extension data. The failure is only deferred in that situation, because reading such a value as a string later throws `InvalidOperationException`.